# Archive or delete? What each does to a project's tags

Cleaning up old claude.ai projects involves a choice that affects the Admin API for project tags, a beta feature for eligible Claude Enterprise organizations. Project tags are key-and-value labels such as `team` set to `legal`, used to group usage and cost in reports.

| Project state | Read tags | Set tags |
|---|---|---|
| Active | Works | Works |
| Archived | Works | Works |
| Deleted | `404` error | `404` error |

Archiving leaves a project fully reachable. The request for an archived project looks exactly like the request for an active one, and this holds for the two kinds of project that the endpoints support: classic projects, which bundle chats, and projects in the new projects experience, each a single ongoing conversation in which Claude coordinates related work. Deletion closes that route, because the endpoints answer `404` from then on. A team that expects to look up or adjust a project's tags later should therefore archive it.

The "Works" cells assume that the project isn't excluded for another reason. Deleted projects share the `404` response with three other named groups:

1. Projects protected with trusted devices
2. Projects that belong to other organizations
3. Projects that claude.ai creates for a feature of its own

That list isn't exhaustive, and further projects can return `404` too.

Two cautions apply to late edits. A tag counts in reports only from the time it is set, so tagging an archived project doesn't reclassify its earlier usage. Also, an archived project differs from an archived tag key or value: once you remove a tag whose key or value is archived, you can't set that tag again.